**Q: How long does the `k12-lesson-plan-creation` skill keep hunting for a standard, and what happens if the results are for the wrong grade?**

The skill, in anthropics/k12-teacher-skills, caps the lookup at 3 calls to the Learning Commons Knowledge Graph tool `find_standard_statement`. Results from the wrong grade band or course count as a miss. Its example is a high-school US History request answered with elementary codes: the search terms missed, so the remaining attempts should use different keywords (the course name, the era, the standard family) rather than falling back early. If no usable standard turns up after 3 calls, Claude is told to stop searching, proceed with the best-matching standard from training knowledge for the grade and topic, and add the partial-coverage footer to the lesson plan.